**Are `data_residency` and `tags` plain strings in the Claude API's archive response?**

*My parser for the Archive Workspace response treats every field as a string. I figured `data_residency` was just a region name and `tags` a comma-separated list. Right?*

No, both are nested objects in the example response of the Claude API's Archive Workspace endpoint, `POST /v1/organizations/workspaces/{workspace_id}/archive`. The Workspace's `data_residency` holds three keys, and `tags` maps keys to values:

```json
{
  "data_residency": {
    "allowed_inference_geos": "unrestricted",
    "default_inference_geo": "global",
    "workspace_geo": "us"
  },
  "tags": {
    "env": "prod",
    "team": "platform"
  }
}
```

In this example, `allowed_inference_geos` is `"unrestricted"`, `default_inference_geo` is `"global"` and `workspace_geo` is `"us"`. The tags `env` and `team` are sample entries. Update your parser to decode both fields as objects.